Annoyed by approval prompts during a weekend side project, Felix asks a colleague how to make Claude Code stop asking and just run whatever it needs.

Claude Code's permission behavior, meaning which edits and commands need his approval, can be configured in its settings file. The permission modes range from Manual, which asks before each file edit and shell command, through Accept edits and Plan mode to Auto mode. Felix should be cautious about skipping permissions, though. Giving Claude Code free rein to run commands means a mistake could be harder to catch before it happens. If the goal is fewer prompts, Accept edits removes them for file edits and common filesystem commands while still asking about others, and Auto mode drops routine prompts while a background classifier checks most actions.